**How to review a spend limit increase request in Go**

These steps use the Anthropic Go SDK (anthropic-sdk-go), where spend limit methods live under `client.Organization.SpendLimits`. In the code, `client` is the SDK client, `ctx` is a `context.Context`, and `requestID` holds the ID of one spend limit increase request.

1. Look at the effective limits. `Effective.List` sends GET /v1/organizations/spend_limits/effective and returns a page, typed `*pagination.PageCursor[anthropic.SpendSummary]`.

```go
var eq anthropic.OrganizationSpendLimitEffectiveListParams
limits, err := client.Organization.SpendLimits.Effective.List(ctx, eq)
```

2. List the increase requests. `IncreaseRequests.List` uses GET /v1/organizations/spend_limit_increase_requests, a path that is not nested under /spend_limits, and gives back a `*pagination.PageCursor[anthropic.SpendLimitIncreaseRequest]`.

```go
var lq anthropic.OrganizationSpendLimitIncreaseRequestListParams
requests, err := client.Organization.SpendLimits.IncreaseRequests.List(ctx, lq)
```

3. Fetch the one under review. `Get` needs only the context and the ID, with no params struct. It calls GET /v1/organizations/spend_limit_increase_requests/{spend_limit_increase_request_id} and returns a single `*anthropic.SpendLimitIncreaseRequest`.

```go
request, err := client.Organization.SpendLimits.IncreaseRequests.Get(ctx, requestID)
```

4. To grant it, call `Approve`. The SDK POSTs to the request's path with `/approve` appended, and the result is an `*anthropic.OrganizationSpendLimitIncreaseRequestApproveResponse`.

```go
var ab anthropic.OrganizationSpendLimitIncreaseRequestApproveParams
approved, err := client.Organization.SpendLimits.IncreaseRequests.Approve(ctx, requestID, ab)
```

5. To turn it down, call `Deny` instead. This POST goes to the request's path with `/deny` appended. `Deny` has no response type of its own; it returns `*anthropic.SpendLimitIncreaseRequest`, the same type that `Get` returns.

```go
var db anthropic.OrganizationSpendLimitIncreaseRequestDenyParams
denied, err := client.Organization.SpendLimits.IncreaseRequests.Deny(ctx, requestID, db)
```